Planning and judgment tend to warrant a bigger model, while execution is often mechanical enough for a small one. A Claude API agent can use that difference by handing fact-gathering to cheap calls and reserving a stronger model for the decision. One worked example, published August 9, 2026 in the Claude Cookbook's cost optimization guide, has five Haiku subagents collect claim details for one Sonnet decider. Spend dropped sharply, though accuracy fell below that of a single model with the whole manual in view. The name for this routing pattern is task decomposition.